Priya runs long refactoring sessions in Claude Code and wants one place to inspect every action before it happens, including work that Claude delegates to subagents and requests that go to her team's GitHub MCP server. She expected to need separate code for each path.

A Claude Code mod covers all of them with one hook, a function that Claude Code runs when a named event happens. The `tool.call` event fires when Claude Code is about to run a tool, and that includes calls made by a subagent and calls to MCP tools. The hook can refuse the call, change its arguments, or let it through. Priya starts by letting everything through and logging it:

```javascript
on('tool.call', async ($, e, next) => {
  $.ui.log('Claude is about to use ' + e.tool)
  return next(e)
})
```

Here `$` is the mods API, `e` is the event, and `next` is the next handler.